**Q: Our company has a central identity provider. Can the MCP Inspector connect to a server through it without the interactive login?**

It can, using **Enterprise-managed authorization**. First set up the enterprise IdP (identity provider) in **Client Settings**, the install-level configuration in the web client's header, which takes the **Issuer**, **IdP Client ID** and **IdP Client Secret**.

Then opt in from the server's own OAuth Settings. With Enterprise-managed authorization on, the Inspector routes that connection through the enterprise IdP instead of an interactive login. The option also adds two fields for the resource's authorization server (AS): a **Resource AS Client Private Key**, and a **Resource AS Expected Issuer** to pin.